Token counting on the Claude API estimates how many input tokens a request contains, and the estimate covers the request's tools. Anthropic publishes, for many models, the size of the tool use system prompt, the special prompt that the API adds when `tools` are used. Token counting is not limited to those models: it also works for models that have no published count.